**What a compaction summary retains**

A compaction summary is the text that replaces an agent's earlier conversation when compaction, a context-management strategy supported in Anthropic's API, runs near the context window limit. It keeps the agent's goals, key decisions, facts and major discoveries. It does not preserve the specific sequence of actions or the exact wording of earlier turns, and it may drop specific numbers. What is retained depends on the compaction prompt, the instruction that guides the summarizing.